The date `2026-10-21` appears in the reference curl example for Update API Key, the beta Claude API call that modifies an organization's existing key at `POST /v1/organizations/api_keys/{api_key_id}`. It is sent as a header value rather than in the path or the JSON body. The header that carries it is `anthropic-version`, a string that this endpoint lists as optional, so the full header line reads `anthropic-version: 2026-10-21`.